**Planning memo: three services, three starting models, one target**

Our team runs three Messages API services that will all move to Claude Sonnet 5.6. The migration checklist depends on the starting model and exists for seven of them: Claude Sonnet 5.5, Claude Sonnet 5, Claude Sonnet 4.6, Claude Sonnet 4.5, Claude Sonnet 4, Claude Haiku 5.5, and Claude Haiku 4.5. Claude Sonnet 5.5 has the shortest path. This memo lists only the work beyond the steps that every starting model shares.

*Work common to our three services.* Each one limits batch requests to 128,000 output tokens, replaces any advisor that Claude Sonnet 5.6 rejects, and expects the advice to be encrypted. The batch step also applies to Claude Sonnet 4.6. The advisor step reaches one model further, covering Claude Sonnet 4.6 and Claude Haiku 4.5.

*Drafting service, on Claude Sonnet 5.5.* Its heavy traffic on the Claude API moves over gradually. A step that changes the system prompt or the tools is applied in new conversations.

*Ticket router, on Claude Haiku 5.5.* Forced tool use gives way to `auto` and strict tools. The rule about new conversations holds here too, so edits to the system prompt or tools start with fresh conversations.

*Report builder, on Claude Sonnet 5.* Forced tool use returns an error on Claude Sonnet 5.6, so this service also switches to `auto` and strict tools. It keeps stored conversations, and it must replay them through the account that produced them.

*Release gate.* No service switches production traffic until it has been tested in a development environment.